**To customize the `ip-legal` plugin, I should edit the `CLAUDE.md` inside the plugin folder, right?**

No. The `CLAUDE.md` that ships inside the plugin is only a template, and every upgrade replaces it. The `ip-legal` plugin in Anthropic's claude-for-legal repository reads your user-specific configuration from a different location, which survives plugin updates:

```
~/.claude/plugins/config/claude-for-legal/ip-legal/CLAUDE.md
```

Running `/ip-legal:cold-start-interview`, the first-run interview about your practice, writes the populated version to that path. After that, edit the file at the config path directly whenever something about your practice changes.